Picture a chat window that fills in an agent's answer as it is produced instead of staying blank until the end. From June 30, 2026, Claude Managed Agents supported this with preview events: `event_start` and `event_delta` carried the text in progress, and the full `agent.message` event came after them. The previews were not sent unless the client opted in. Opting in meant calling `GET /v1/sessions/{session_id}/events/stream` with the `event_deltas[]` query parameter, which turned on the feature called event deltas.